**A main loop for a Zoom Windows SDK application**

The main loop of a Zoom Windows SDK application has to keep messages moving until the program quits, then clean up. One way is a loop that calls `TranslateMessage(&msg)` and `DispatchMessage(&msg)` for each message, leaves when the message is `WM_QUIT`, and is followed by a call to `CleanUPSDK()`. Its header is:

```cpp
while (GetMessage(&msg, nullptr, 0, 0))
```

In the Zoom plugin's Windows message loop guide this is Pattern 2, blocking with `GetMessage()`, intended for the main application loop.